**My users are on the US West Coast. How do I make an agent's searches reflect that and stick to a couple of sources? I'm using the Python SDK.**

Put `user_location` and `allowed_domains` on the `web_search` config when you create the Claude Managed Agents agent (beta header `managed-agents-2026-04-01`):

```python
client = Anthropic()

agent = client.beta.agents.create(
    name="West Coast Researcher",
    model="claude-opus-5-6",
    tools=[{
        "type": "agent_toolset_20260401",
        "configs": [{
            "name": "web_search",
            "allowed_domains": ["docs.example.com", "arxiv.org"],
            "user_location": {
                "type": "approximate",
                "country": "US",
                "timezone": "America/Los_Angeles",
            },
        }],
    }],
)
```

`user_location` localizes the search results, here to an approximate US location in the Los Angeles time zone. `allowed_domains` makes the two listed hosts the only ones search can reach. That list covers `web_search` only, since `web_fetch` has its own entry and list.